Admin, developer, restricted developer and user are the four roles that a service account can be moved to within a workspace through the Claude API's beta organization API. In a request they are written as the exact strings `"workspace_admin"`, `"workspace_developer"`, `"workspace_restricted_developer"` and `"workspace_user"`. One of them goes in the `workspace_role` body parameter of Update Service Account Workspace Member, which is called with `POST /v1/organizations/workspaces/{workspace_id}/service_accounts/{service_account_id}`.